**Q: Say the network drops halfway through a meeting. What is a Zoom RTMS bot supposed to do then?**

It should notice the drop, retry with growing delays and eventually stop. In the RTMS (Real-Time Media Streams) bot guide of the partner-built Zoom plugin, from Anthropic's anthropics/knowledge-work-plugins repository, the bot detects the WebSocket close and reconnects with exponential backoff. The default base delay is 2 seconds, giving the sequence 2s, 4s, 8s and so on. The bot stops after the maximum number of reconnection attempts, which defaults to 3.

```javascript
reconnect_max_attempts: 3,           // Max reconnection attempts (default: 3)
reconnect_base_delay_ms: 2000,       // Initial delay: 2s (default: 2s)
```

Both values are customizable.